**Pulling per-agent or per-session usage from code**

*We generate internal spending reports with a script. Which API breaks Claude Managed Agents usage down by agent, or by individual session, across the organization?*

Use the Usage and Cost Analytics API and choose the grouping that matches your report. Group by `agent_id` to see usage for each agent. Group by `session_id` to see usage for each Managed Agents session.

Take care with the name, because a legacy Usage and Cost API also exists. Managed Agents (beta) session usage appears in that older API's usage report too, where grouping by `account_id` or `service_account_id` tells you which account the usage is reported under. For agent-level and session-level views, the Usage and Cost Analytics API is the one to call.